Raising effort is the first move when Claude gives shallow answers with thinking in use on the Claude API. Effort sets how many tokens Claude spends on the whole response, including how often and how deeply it thinks before answering. Steering the thinking from the prompt is the second move, taken after effort has been raised.